`error C2039: 'uint32_t': is not a member of 'std'` is a build error seen with the Zoom Video SDK for Windows. According to the Zoom plugin's Build Errors Guide, it appears because the SDK headers use `uint32_t` without including `<cstdint>`. The fix is to add `#include <cstdint>` before any SDK header and after `#include <windows.h>`:

```cpp
#include <windows.h>
#include <cstdint>      // Add this!
#include "zoom_video_sdk_api.h"
```